**Q: Can I edit my Claude deck from my phone?**

Not directly. A deck is an artifact, one of the standalone outputs you create with Claude, and three actions on artifacts happen on desktop or web: editing directly, leaving comments, and changing sharing. To retype a slide title yourself, comment on a passage or give a colleague access, switch to a computer or the web version.

On mobile, you can ask for an artifact in any conversation with Claude, and you can open it full screen in the Artifacts tab. That lets you request a deck while you're out, look it over on your phone, and make hands-on edits later on desktop or web.